During a key-management drill, an infrastructure team disables the encryption key that its organization manages itself. Their transcript exporter was written to watch each message for a "key revoked" flag, yet that branch never fires and requests fail outright.

This matches how the Compliance API behaves for Claude Enterprise local sessions, meaning sessions on users' machines. When a customer-managed key is unusable, for example revoked, `GET /v1/compliance/apps/sessions/local/{session_id}/messages` returns 503 Service Unavailable instead of a transcript with flagged messages.

The flag the team coded against is `cmek_key_revoked`, a `provenance.reason` for messages whose `provenance.type` is `content_unavailable`. It is reserved for content encrypted under the organization's customer-managed key when that key is unavailable, and it is not currently returned. The exporter therefore needs 503 handling today, and it should keep the `cmek_key_revoked` branch for forward compatibility.